An export script is half written: it dumps past conversations from a Claude-powered aquarium-care assistant into a test folder, ready to commit. The developer wants to replay them after adding a tool and compare the results.

Replaying inputs and grading outputs is an eval, and production transcripts are its highest-fidelity inputs. Copying them is acceptable only after checking that they hold no PII (personally identifiable information) barred from the repo and that no retention policy will force their deletion.

If either check fails, one option keeps the real inputs without the copies. The repo stores only each input's identifier. The eval runner, usually a plain Python script that runs the Claude app against each input, fetches the real input by that identifier at eval time. Nothing sensitive ever lands on disk. The other two options are an owner-anonymized sample and synthetic rewrites.